**Calibration in saas-msa-review**

The saas-msa-review skill in Anthropic's claude-for-legal repository, which reviews SaaS subscription agreements, tells Claude to scale its negotiating effort by two factors: contract value and switching cost. Its illustration compares two purchases. A $5K/year tool with easy alternatives gets a lighter touch, while a $500K/year platform that the company will build on top of gets the heavier one. The guidance appears in the skill's note on what to fight over with vendors.